To narrow the destinations for files that Claude uploads from a local Code session in Claude Desktop on third-party (3P), an administrator restricts the sites Claude can open in the built-in browser, using the site lists of allowed and blocked sites. Pages on `localhost` are the exception, since uploads to them aren't limited by those lists. The upload feature is present in Claude Desktop 19.39161.0 or later.